Giving Claude a second chance at a flawed tool call takes a single message on the Claude API. Say the `tool_use` block with id `toolu_01A09q90qw90lq917835lq9` arrived with no `location`, although the tool requires one. Tell Claude what was absent, and it can repeat the call with that value filled in. The vehicle is a `user` message holding a `tool_result` block marked `"is_error": true`:

```json
{"role": "user", "content": [{"type": "tool_result", "tool_use_id": "toolu_01A09q90qw90lq917835lq9", "content": "Error: Missing required 'location' parameter", "is_error": true}]}
```